A bookkeeper asks Claude to read a supplier's invoice file. Instead of text, a picture of the first page comes back, and she wonders whether the later pages were read at all.

This is documented behavior of PDF Tools, a plugin in the Claude marketplace. If a selected `read_pdf_content` extraction has no text, the plugin returns a rendered image of page 1 when one is available. The fallback image is of page 1.

Her doubt about the rest is reasonable. The plugin's listing says to treat mixed text/raster documents, and raster pages after page 1, as potentially unrecognized by broad text reads. A raster page is one stored as an image without a text layer. PDF Tools can separately render full pages or bounded regions to PNG for host or model vision, which is how such later pages can be viewed.